**When a plugin change doesn't show up in Claude Code**

You edited a plugin and Claude Code behaves as before. Begin by finding out whether the files are valid, which `claude plugin validate <path>` answers from the shell. Next, make the session pick up what is on disk by running `/reload-plugins`. After that, see what was found and what failed by opening `/plugin` and reading its **Installed** and **Errors** tabs. Finally, return to the shell and confirm the load status with `claude plugin list`. Take the checks in that sequence.